**Q: Once I've read the release notes for a stage of a Zoom SDK upgrade, how does the Zoom plugin suggest organizing the work that comes out of them?**

The SDK Upgrade Workflow, part of the partner-built Zoom plugin in the anthropics/knowledge-work-plugins repository, calls each stage of an upgrade a hop. Its fifth step extracts the required actions for every hop and classifies them under six categories:

- Auth/token contract changes
- API renames/signature changes
- Initialization/lifecycle changes
- Event payload/callback changes
- Build/dependency/runtime requirements
- Feature removals/deprecations

A renamed method, for instance, goes under API renames/signature changes, and a changed callback goes under event payload/callback changes. The classification is done separately for each hop.